With `ant auth login`, the `ant` CLI for the Claude API signs in through a web browser.

```bash
ant auth login
```

The command opens an OAuth flow against the Claude Console. The credentials that result are saved on the local machine, and from then on the CLI uses them when it calls the Claude API.